`creative-fatigue-scan` is a skill in the PaidSync plugin, which connects Claude to a user's own ad accounts. It is used when someone asks which Meta ads are tired, about creative fatigue, why Meta results slide as frequency climbs, or what creative to brief next. The first things that the skill reads are Meta's own fatigue flag and rankings.